Spend-threshold alerts in Claude Enterprise notify admins when spending reaches 75% and 90% of an org-level spend limit. Their purpose is to leave time to raise the cap before anyone is blocked in the middle of a task. Pooled group budgets, in which a group's members share one pool, follow a separate schedule: they alert billing admins at 50%, 75%, 95% and 100% of the pool.